**Q: Can someone show me a minimal Python example of a Claude tool-use loop that compacts its own context?**

Create a tool runner with the Anthropic Python SDK (0.74.1 or later, Python 3.11 or higher), pass `compaction_control`, and iterate over it. This pattern follows the Claude Cookbook tutorial of November 24, 2025:

```python
runner = client.beta.messages.tool_runner(
    model=MODEL,
    max_tokens=4096,
    tools=tools,
    messages=messages,
    compaction_control={
        "enabled": True,
        "context_token_threshold": 5000,
    },
)

for message in runner:
    print(message.usage.input_tokens)
```

`client`, `MODEL`, `tools` and `messages` are your Anthropic client, model ID, tool list and starting conversation. Each pass of the `for` loop is one turn. When token usage exceeds 5,000, the history is replaced with a summary and the task continues. With Opus 4.6, server-side compaction is the recommended choice.